Halfway through a security scan, an engineering manager looks over a developer's shoulder and sees suspected problems being counted. She asks whether those are confirmed bugs that she should put on the team's list.

They are not all confirmed. In a scan by the Claude Security plugin for Claude Code, a possible flaw moves through three steps. It begins as a lead, which is a place in the code that a researcher agent reports. Next it is a candidate, on which two or three verifier agents vote in the Panel stage. It becomes a finding when the verifiers confirm it, and the report lists it.

The `claude-security --tui` view counts leads and candidates during the run, but findings show when the scan ends, so the manager should wait until then.